An upgrade that changes nothing but the model can turn working Claude API tool requests into 400 errors. Consider a search assistant that runs on Claude Opus 5 with this setting:

```json
{"type": "tool", "name": "search_database"}
```

Pointed at Claude Opus 5.5, the assistant's requests are refused, and a move from Claude Fable 5 to Claude Fable 5.1 has the same result. The cause is that value of `tool_choice`: types `tool` and `any` force a tool call, and forced tool use is a model-specific capability that the two newer models lack.